The agent behind a car-rental counter's booking tool can't call its internal fleet server, and the developer wants to know whether the network or the certificate is to blame. One log line narrows it down:

```
tls handshake failed
```

In an MCP tunnel on Claude Platform, a research preview feature, the proxy writes this message when Anthropic rejects the proxy's certificate during inner TLS. Inner TLS is the encrypted session from Anthropic to the developer's proxy. It is the second of three layers where a request can fail, after the outbound connection to the tunnel edge and before routing toward the upstream MCP server.

The message therefore points the car-rental developer at the certificate: its expiry, whether its Subject Alternative Name matches `*.<tunnel-domain>`, and whether the signing CA is registered with Anthropic for this tunnel.